`hiring_decision.md` is a sample output report in the anthropics/claude-cookbooks repository on GitHub, stored at `claude_agent_sdk/chief_of_staff_agent/output_reports/hiring_decision.md`. It belongs to the chief of staff agent example, one of the repository's recipes for the Claude Agent SDK. Titled "Budget Impact Analysis: Hiring 3 Senior Engineers", it weighs a hiring decision for TechStart Inc, a made-up company. The cash, burn and revenue figures in it are sample data and describe no real business.